Organic growth, margin expansion, M&A and multiple expansion are the value creation levers listed in a private equity investment committee memo, on the same single page as the 100-day priorities and the 3-5 pillars that explain why the investment is attractive. That page is the Investment Thesis in the memo format used by ic-memo, a skill in the anthropics/financial-services repository that Anthropic publishes on GitHub.